On the hosts of a food-delivery company, Vault Agent already writes a fresh HashiCorp Vault token to disk. The developer deploying a self-hosted Claude Managed Agents server for courier-support agents wants the server to use that token and skip a login of its own.

When `secret_store.type` is `hashicorp_vault`, the server offers three login methods: `token_file`, `kubernetes` and `approle`. Exactly one must be configured. For this host the match is `secret_store.token_file` (`CMA_SECRET_STORE__TOKEN_FILE`), the path of a file containing a Vault token that a separate process, such as Vault Agent, keeps current.

```yaml
secret_store:
  type: hashicorp_vault
  prefix: courier-support/
  address: https://vault.example.com
  token_file: /run/vault-agent/token
```

The setting holds a path, so the token stays out of the YAML settings file. The developer should not add `kubernetes` or `approle` settings as a fallback, because only one method may be set.